**Q: Which Claude connector for what? We use NetSuite, Ramp, and SharePoint. A sister company is on Xero.**

NetSuite gives Claude GL (general ledger) detail, balances, and budget lines for close and variance questions. Ramp brings in your spend data when you want to dig further into a variance. For SharePoint, use the Microsoft 365 connector, which reaches workbooks, templates, and past commentary in SharePoint or OneDrive. There is also a Snowflake connector for actuals and budget tables if finance reports from a data warehouse. Your sister company, or any team whose books are in Xero, QuickBooks, or another system, can browse the full list of finance connectors for Claude.